**I'm filling in a launch risk review. What should I write down for the "sign in with Claude" login option?**

Record it as prerelease software. Signing in with Claude is a Beta Service, and Anthropic warns that it might not be suitable for production use. The concrete risk is change: endpoints, parameters and behavior can all shift while the beta runs, so an integration that works today may need updates.

For the terms column, note that the service is provided under your agreement with Anthropic, such as the [Commercial Terms of Service](https://www.anthropic.com/legal/commercial-terms), and under the [Service Specific Terms](https://www.anthropic.com/legal/service-specific-terms). Those are the two documents to attach to the review.